**I was under the impression that a Claude API list call returns the complete collection in one response. Can I just loop over `data` in Ruby and be done?**

Looping over `data` covers one page only, because list methods in the Claude API are paginated. The Anthropic Ruby SDK gives you two ways to continue. `auto_paging_each` is an iterator that fetches more pages as needed, so you don't request them by hand:

```ruby
anthropic = Anthropic::Client.new
page = anthropic.messages.batches.list(limit: 20)

page.auto_paging_each do |batch|
  puts(batch.id)
end
```

The alternative is the pair `#next_page?` and `#next_page`, for more granular control: check whether another page exists, then fetch it yourself.